# Recipe: a quieter Claude Code terminal

Permission prompts and tool-call output can crowd a long Claude Code session. This recipe reduces both and keeps Claude's edits available for review.

**You need:** a project with some past Claude Code transcripts, and fullscreen rendering in the terminal for the second step.

**Step 1: trim the prompts.**

```
/fewer-permission-prompts
```

The bundled skill goes through your transcripts looking for Bash and MCP tool calls that are both common and read-only. From those it builds a prioritized allowlist and adds it to the project's `.claude/settings.json`, so that you see fewer permission prompts.

**Step 2: trim the display.**

```
/focus
```

Focus view shows three things: the last prompt you sent, a one-line tool-call summary that includes edit diffstats, and the final response. The command is a toggle, so running it again turns the view off. In the terminal the choice stays in effect across sessions, and setting `viewMode` in settings overrides it. The rules differ from a Remote Control client, where `/focus` lasts for the current session only and requires Claude Code v2.1.281 or later.

**Step 3: look at the actual changes.**

```
/diff
```

Focus view condenses tool calls to one line, so use `/diff` when you want to review the changes themselves. It covers the changes in your working tree, including the edits Claude has made up to that point, and it is the command to run before you ship.